# Design note: keeping a custom eval page local and inert

A page built in addition to `report.html`, in the eval and hillclimb workflow of the `claude-api` skill, displays material that a model wrote. The default design has two goals. The page is local, meaning that it needs no network, and it is inert, meaning that content read from disk is treated as data.

**The page's own resources.** The author includes no CDN scripts, no remote fonts and no remote images. With nothing to fetch, the file opens from `file://` and eval data remains on the machine.

**Embedded content.** The author's restraint covers only the author's markup. A `Content-Security-Policy` meta tag extends the restriction so that nothing embedded can load from the network either:

```html
<meta http-equiv="Content-Security-Policy"
      content="default-src 'none'; script-src 'unsafe-inline'; style-src 'unsafe-inline'; img-src data:">
```

Scripts and styles are inline under this policy. Because `img-src` lists only `data:`, every image has to be inlined as a `data:` URI.

**Markup produced by a model.** Two formats get dedicated containers:

- HTML is displayed only within an `<iframe>`. Its `sandbox` attribute carries no `allow-` flags, and its `srcdoc` attribute holds the HTML, escaped exactly as any other attribute value would be.
- SVG is displayed only through an `<img>` element. Combined with the policy above, the image source is a `data:` URI.

As an illustration, the model output `<h1>Invoice</h1>` reaches the page as:

```html
<iframe sandbox="" srcdoc="&lt;h1&gt;Invoice&lt;/h1&gt;"></iframe>
```

The reader sees the rendered heading in the frame, while the surrounding page holds the model's HTML only as an escaped attribute value.